A board member asks why the company's security team, despite a large budget, says it can watch only part of the business. The Vega case study on claude.com describes the usual cause. In theory a large enterprise could ingest everything into a security information and event management (SIEM) platform, but at enterprise scale that is often too complex and cost-prohibitive. Teams typically ingest only the fraction they can afford, and everything outside it becomes a blind spot.

Adding AI does not remove the gap. Eli Rozen, Vega's Co-founder and CTO, put it this way: "AI agents are only as effective as the data they can access, and most security architectures are either too fragmented or too slow to support agentic cyber defense at scale." A security operations center that sees only a sampled slice inherits every blind spot the sampling created.